**Q: New admin here. Our team keeps its plugins in a Git repo. How do I get them to show up inside Claude Desktop on 3P?**

Add the repository to the managed-configuration key `allowedPluginMarketplaces`, which the app calls "Plugin marketplaces". The key holds an array of objects, and each object describes one marketplace: either a Git repository or a hosted `marketplace.json` file. The entries you list are shown as plugin marketplaces on Claude Desktop's Plugins page. The key has been available since version 1.17377.1.

```json
{
  "allowedPluginMarketplaces": [
    { "source": "github", "repo": "acme/plugins" }
  ]
}
```

By default, users add the plugins they want from that marketplace themselves. An entry's `installationPreference` field controls whether they get plugins automatically instead.